**Aren't short error strings cleaner for a model to read?**

*I've always trimmed tool errors to one word. In my Claude API app on `claude-opus-5-6`, every exception becomes `"failed"` with the error flag on. Less noise, I figured.*

That trimming removes what Claude needs. A generic `"failed"` in a `tool_result` gives `claude-opus-5-6` no cause and no next step, so it has to guess. An instructive message states what went wrong and what to try next:

```json
{
  "type": "tool_result",
  "tool_use_id": "toolu_01A09q90qw90lq917835lq9",
  "content": "Rate limit exceeded. Retry after 60 seconds.",
  "is_error": true
}
```

The first sentence in `content` names the problem, and the second names the action. With both, Claude has the context to recover or adapt. Replace your one-word mapping with a message per failure type that follows this pattern.